Repairing a batch of shallow generated test cases takes more of a developer's effort than writing cases by hand would have. Shallow cases appear when eval inputs for a Claude-powered app are invented from the system prompt with nothing real behind them. The remedy is to supply three to five genuine examples and one sentence about what counts as difficult in the domain, and to generate variations informed by the system prompt, tool descriptions, docs and tests. `/claude-api build-eval` requires this whenever it synthesizes inputs from the codebase, its lowest-fidelity source.